Even in a shell where `ANTHROPIC_API_KEY` is exported, a developer can still get the OAuth token of a logged-in `ant` profile for a raw Claude API request. Credential printing in Anthropic's `ant` CLI ignores that variable and takes the token from the named or active profile. No separate refresh step comes first, because the printing command renews the token itself if it has to. The command with both properties is `ant auth print-credentials --access-token`.